A `max_tokens` value of 4,096 proved too small in one of Anthropic's tests: asked to summarize a long conversation under that limit, Claude Opus 5.6 frequently produced no summary. The same testing showed that this model writes lengthier summaries than Claude Opus 5.5 does. Developers who move an application from Claude Opus 5.5 to Claude Opus 5.6 should therefore review the limit that they use with compaction, the beta feature that generates these conversation summaries.